**Can delayed output be sent on its own?**

Sometimes. If Claude's previous response ended the turn and was not empty, a `user` message made of nothing but the delayed `tool_result` is valid. If that response called tools, the delayed output rides along with the answers to those calls. Neither pattern covers a response containing a server tool call or an MCP connector call that has no result yet, which is handled separately. The delayed block in question is what the Claude API's async tools term a late result.